**Which Cowork plugin handles calendars, company search, or new plugins**

Someone who needs help with tasks, calendars, daily workflows, and personal context in Anthropic's Cowork would pick the Productivity plugin. Locating information spread over a company's tools and docs is the job of Enterprise search. Building a new plugin from scratch and customizing it falls to Plugin Create/Customize. All three belong to the open-source collection that Anthropic's team built, used, and released for Cowork, whose plugins package skills, connectors, slash commands, and sub-agents.